Choosing a model for a GitLab job that runs Claude Code on Amazon Bedrock happens in the job configuration or in the prompt, provided the workflow supports doing so. The identifier to pass carries a region-specific prefix, as in `us.anthropic.claude-sonnet-4-6`. That prefixed form is how Amazon Bedrock model IDs for Claude are written, and it applies to Claude Code GitLab CI/CD (beta) on that provider.